**Q: For my hill-climb plan on a Claude app, I guessed a few seconds per case and multiplied out the run time. I also counted only the eval runs in the budget. What am I missing?**

Two things need fixing. First, replace the guess with a measurement: time a real run of the eval end-to-end and scale that wall-clock figure up. Second, hill-climbing spends more than eval passes, because each round includes analysis turns in which the results are read and the next change is proposed. Add a rough allowance for those turns. Precision isn't needed for that line, as the analysis is typically small relative to the eval itself.